# Federation rules in the Claude API

A federation rule is an authorization rule that binds an external OpenID Connect (OIDC) identity to Anthropic. In the beta organization endpoints of the Claude API it is the `BetaFederationRule` object, with `type: "federation_rule"`. During token exchange, the rule evaluates its match conditions against the verified JSON Web Token (JWT) and mints an OAuth access token. That token is scoped to a single workspace where the rule is enabled. If the rule is enabled for several, the caller picks one at exchange time.

Four fields shape the exchange.

**`match` decides which JWTs qualify.** It needs at least one of `subject_prefix`, `claims` or `condition`. A wildcard-only prefix such as `*` does not count. Neither does `audience` on its own, nor an `iss` entry in `claims` that repeats the issuer's own `issuer_url`. Every populated matcher field has to pass.

**`target` decides who the token acts as.** At creation this is currently always a `service_account` target. Code that reads a returned rule should check the target's `type` before its other fields.

**`oauth_scope` decides which scopes are granted.** It holds space-separated OAuth scopes. A caller authenticated with an OAuth token can set or manage `workspace:developer` or `workspace:inference`. Other scopes, `org:admin` among them, may need a Console session.

**`token_lifetime_seconds` decides how long the token lasts.** The range is 60 to 86400 seconds, and the default is 3600, or one hour. The remaining validity of the presented assertion also limits it, because minted tokens are capped at `max(60, min(token_lifetime_seconds, 2 × remaining assertion validity))` seconds.